# The EndConversation tool in Claude Code

EndConversation is a built-in Claude Code tool that ends the current session. Claude calls it in just two situations. The first is sustained abuse: the user keeps sending abusive messages after Claude has given a clear warning and failed to redirect the conversation. The second is a direct request: the user explicitly asks Claude to end the session and confirms when Claude asks whether to proceed. Frustration, profanity, and a task going badly are not grounds. A request for harmful content isn't either; Claude declines it and the session continues.

In the CLI, the tool exists only when the session's model is Claude Opus 4.8, Claude Sonnet 5, Claude Fable 5, or a later version in one of those families. The session must be an interactive terminal session, which includes `claude` running in an IDE's integrated terminal, the way the JetBrains plugin runs it. A `--bare` session never has the tool, since bare mode loads only shell and file tools. Several cloud providers and cloud gateway sign-ins also exclude it.

Once Claude ends an interactive session, the session locks. New prompts and most commands get this reply:

```
Claude ended this conversation. Start a new session (or /clear) to continue.
```

Five commands keep working: `/clear`, `/resume`, `/help`, `/exit`, and `/feedback`.

The ending is written into the session's transcript, and the history is kept. Resuming that session therefore brings the lock back. Resuming it in non-interactive mode with `-p` produces an error and exit code 1, which stops a script from treating the ended run as a success.